Priyanka, an operations engineer at a publishing house, has misplaced a token that a colleague stored in a vault months ago. She hopes to read it back out through the Claude API and paste it into another tool.

That plan will not work. The beta Retrieve a Credential endpoint, `GET /v1/vaults/{vault_id}/credentials/{credential_id}`, returns a `BetaManagedAgentsCredential` object, which represents a credential stored in a vault. Sensitive fields are never returned in responses, so the secret she wants is absent from the object.

The call is still useful for inspecting the record. In the example response, the object includes the credential's `id`, `vault_id`, `display_name`, `metadata`, timestamps and an `auth` object that names the authentication type and an MCP server URL. Priyanka can confirm which credential she is looking at, but she needs to get the token from somewhere else.